The monthly inference bill at a fintech startup jumped, and the CTO asks Dele who the heaviest users were. His first idea is to fetch all pages of spend data and rank them in a script.

A Claude apps gateway can do the ranking itself. Adding `sort=spend_desc` to the `/v1/organizations/spend_limits/effective` endpoint, which reports each principal's resolved cap and period-to-date spend, puts the top spenders first. The sort has one requirement: the request must carry exactly one `period[]` value, chosen from `daily`, `weekly`, or `monthly`.

```
GET /v1/organizations/spend_limits/effective?sort=spend_desc&period[]=monthly
```

The `period[]` parameter is otherwise repeatable, but leaving it out or passing two values doesn't meet the condition for this sort. If the CTO also wants this week's ranking, Dele makes a second request with `period[]=weekly`.